**Comparison: what `/policy-redraft` leaves to people and to future skills**

In Anthropic's claude-for-legal GitHub repository, the regulatory-legal plugin's `/policy-redraft` skill proposes edits that close a gap, which is a mismatch between a policy and a regulation recorded in the plugin's gap tracker. The table sets the tasks the skill declines beside the person, command or principle that covers them.

| Task the skill does not perform | Where it belongs |
|---|---|
| Applying the redraft to the original policy | This is the policy owner's action. |
| Closing the gap in the tracker | The gap closes when the redraft is applied and approved. |
| Recording a resolution note | The policy owner or the user can add one after application and approval, with `/regulatory-legal:gaps --close`. |
| Rewriting the whole policy | The skill makes the smallest possible edit that closes the gap. |
| Redrafting several policies together | A `:package` command for multi-policy fan-out is described as a future skill. |
| Running the "apply" workflow | An `:apply` command with an approval gate is described as a future skill. |

The first three rows pass work to a person. The skill's restraint toward the tracker is complete: besides leaving the gap open, it does not set the gap to in-progress and does not alter the `notified` field. Anyone who wants a paper trail for the redraft therefore relies on the resolution note entered by the policy owner or the user.

The last three rows concern scope. Each run addresses one gap and one policy and yields one memo, so a request that spans several policies falls outside what the skill produces. The skill's file names `:package` and `:apply` only as future skills.